**Turning Claude's reply into a runnable query**

A Text to SQL program has to separate the SQL statement from the rest of the model's text before passing it to a database. The Claude Cookbook's Text to SQL guide (September 23, 2024) does this in Python with two string splits and a strip:

```python
def generate_sql(prompt):
    response = client.messages.create(
        model=MODEL_NAME,
        max_tokens=1000,
        messages=[{"role": "user", "content": prompt}],
    )
    return "".join(block.text for block in response.content if block.type == "text").strip()

result = generate_sql(prompt)
sql = result.split("<sql>")[1].split("</sql>")[0].strip()
result = run_sql(sql)
```

`client` is `Anthropic()`, `MODEL_NAME` is `"claude-sonnet-5-5"`, and `run_sql` runs the statement on SQLite. The splits rely on the prompt telling Claude to wrap its query in `<sql>` tags.